**Q: When I contribute to the Anthropic SDK for Rust, what am I vouching for about where the code came from?**

Two things, both in section 5 (Original Creation) of the SDK's Individual Contributor License Agreement v2.2 with Anthropic, PBC. First, you represent that each of your Contributions is your original creation; submissions made on behalf of others are handled separately under section 7. Second, you represent that your submissions include complete details of any third-party license or other restriction associated with any part of your Contributions. Related patents and trademarks are named as examples of such restrictions, without limiting the list. This disclosure covers restrictions of which you are personally aware.